Signing in as an admin of the Claude Platform organization, or else contacting Anthropic support, is what to do when a different Verification Portal profile already manages the organization on your cloud account. The conflict shows up after you click **Refresh** on a linked AWS account, Google Cloud project, or Azure subscription. You can recognize it by the portal's exact wording: “The Claude Platform organization on this account is already managed under another Verification Portal profile”.